A person who wants to make more sense of the health information in their athenahealth medical record can link that record to Claude. The piece that makes the connection is called the athenaPatient MCP connector. On the Claude marketplace it is offered through the listing named athenahealth, which is labeled as a beta.